**The Lawtern plugin for Claude: purpose and structure**

Lawtern is a plugin in the Claude marketplace for work with Polish law and the law of the European Union. Its listing describes the material it supplies as verified sources, and names five kinds: legislation, case law, decisions, registers and calculators. The listing also carries a limit on how the output should be read. Answers are informational, and they do not constitute legal advice.

The plugin has two parts. The first is an MCP connector, also named Lawtern, which connects to `mcp.lawtern.com` and is the route by which the legal sources are delivered. The second is a package of law-firm skills, each devoted to a kind of legal task, which the listing summarizes as covering research, verification of entities, and the analysis and editing of contracts.

Eight skills make up the package, all with Polish names:

1. `asystent`
2. `orzecznictwo`
3. `podmioty`
4. `pytanie-prawne`
5. `redakcja`
6. `spory`
7. `terminy`
8. `umowy`

The first of these plays a different role from the other seven. The `asystent` skill ("assistant") is the entry point for working with Polish and EU law in Lawtern under either of two conditions: the request is general, or it touches several fields at the same time. It does three things in that situation. It recognizes what the task is, it establishes which facts are missing, and it leads to the Lawtern skill suited to the task.